**Side by Side: One Rubric Fix, Two Possible Outcomes**

Consider an app built on Claude and tuned with `/claude-api hillclimb`, where each round produces a variant that is scored on a fixed eval and compared with the baseline (the starting version). In this made-up case, the app's prompt asks for a brief answer while the grading rubric rewards an exhaustive one. A prompt and a rubric that want different things count as *grader disagreement*, and so does a correct-looking output that is marked wrong. Editing the tuned content is the wrong response; the grader is corrected.

A corrected grader is then applied to all variants, in place, using the outputs already stored. Before the new grades replace the old ones, the two sets are compared on two questions: how many cases changed, and whether the variants still rank in the same order.

| After re-grading | Outcome A | Outcome B |
|---|---|---|
| Previous best variant | Still first | Overtaken, or ahead only within noise |
| Lead over baseline | Held | Possibly collapsed |
| Meaning | Earlier rounds still stand | Earlier rounds chased the wrong signal |
| Next step | Continue the loop | Propose restarting from baseline |

Outcome A requires both conditions: the same winner and an intact lead. Either a flipped ranking or a lead reduced to noise is enough for outcome B. In that case the user is shown a before/after table of grades as the evidence behind the restart proposal. That table depends on the old grades, so the comparison has to come before the overwrite.